**Deciding who gets a ticket, and how fast**

A message lands in Kwame's queue at an analytics vendor: a large customer's dashboard has been blank since morning. He has to decide what kind of problem it is, how urgent it is and which team should take it.

The `/triage` command of Anthropic's Customer Support plugin categorizes, prioritizes and routes a support ticket or customer issue. It returns structured categorization, a priority assessment and routing recommendations. Kwame's case matches the README's illustrative example:

```
/triage Customer says their dashboard has been showing a blank
     page since this morning — they're on the Enterprise plan
```

In that example Claude sets the category to Bug and the priority to "P2 — High (core feature broken, enterprise customer)". It recommends routing to Tier 2 Support to investigate browser and account specifics, then escalating to Engineering if the problem is reproducible.